**The application data directory cannot be relocated**

The application data directory, where Claude Desktop on Claude for Government stores a user's conversations and projects, has a fixed location for each user and cannot be moved. On Windows it sits outside the roaming profile. Conversations and projects do not sync between devices. For a backup or a move to new hardware, administrators use their endpoint management tools to copy the folders that hold the user's data. The copy replaces any Claude Desktop data already present on the new device.